Some tool calls that appear on the primary thread of a Claude Managed Agents (beta) session should be answered on arrival, with no wait for an idle whose reason is `requires_action`. These calls originate in other threads and are cross-posted, so the client sees them on the session stream. The threads that this handling applies to are those of a dynamic workflow run, the mechanism for work split into many pieces.